**Where the Claude Office add-in finds its models on an Anthropic-format gateway**

A model listed by an organization's LLM gateway may still be absent from Claude for Outlook, which offers only the listed models that it supports. The list itself is fetched at two moments: when a user signs in to Claude for M365, and whenever the add-in's pane loads. This discovery happens on gateways whose manifest format is the following:

```
gateway_api_format: anthropic
```

The request that retrieves the available Claude models is `GET /v1/models`.